**I figured Claude would only give me competitor notes as a wall of text. Can it make an actual dashboard?**

It can. Ask Claude for a React-based competitive intelligence dashboard, and it can build a list view that shows all your competitors along with a detailed battlecard, a per-competitor sales reference sheet, for each one. You can also steer how it looks by describing the style in the prompt. For example:

```
Build a React-based competitive intelligence dashboard with a list view showing all three competitors and detailed battlecards for each. Build it like a modern analytics dashboard - clean, flat, metric-dense, with that tech meets creative minimalism.
```

This request works well as the second half of a prompt whose first half has Claude analyze your CRM deal notes and research those competitors on the web.